**What do I lose by leaving `caching` off the advisor entry?**

*I kept my advisor definition minimal: type, name, model. The conversations run long, with repeated consultations. Am I missing anything by skipping `caching`?*

You are missing cache reads on the advisor's side. With the Claude API's advisor tool (beta, server-side), the advisor is the more intelligent model that the executor model consults, and it has its own prompt. That prompt is not cached when the tool definition omits `caching`. Add the field to change this:

```json
{
  "type": "advisor_20260301",
  "name": "advisor",
  "model": "claude-opus-5-5",
  "caching": {"type": "ephemeral", "ttl": "1h"}
}
```

Each advisor call then writes a cache entry at the chosen TTL (time to live), one hour in this example. Later calls in the conversation read the stable prefix of the prompt from the cache.